`[]anthropic.SkillParams` is the slice type that lists Agent Skills in the Anthropic Go SDK. An entry with `Type: anthropic.SkillParamsTypeAnthropic`, `SkillID: "pptx"` and `Version: anthropic.String("latest")` refers to Anthropic's skill for building presentations. Stored in a variable, the slice serves the first request and any later request on the same container. Those requests also need a code execution tool in `Tools`.

```go
skills := []anthropic.SkillParams{
    {Type: anthropic.SkillParamsTypeAnthropic, SkillID: "pptx", Version: anthropic.String("latest")},
}
```